Homeowners send roof-survey PDFs to a solar-panel installer's quoting system. Its Java developer wants each survey stored on Claude Platform and has started assembling the HTTP upload by hand with a general-purpose client.

The Anthropic Java SDK has a method for this: `client.files().upload(params)`. Its argument is a `FileUploadParams` object that describes the file, and its result is a `FileMetadata` object. Both classes live in the package `com.anthropic.models.files`.

```java
import com.anthropic.core.MultipartField;
import com.anthropic.models.files.FileMetadata;
import com.anthropic.models.files.FileUploadParams;

FileUploadParams params = FileUploadParams.builder()
    .file(
        MultipartField.<InputStream>builder()
            .value(Files.newInputStream(Paths.get("/path/to/file.pdf")))
            .contentType("application/pdf")
            .build()
    )
    .build();

FileMetadata fileMetadata = client.files().upload(params);
```

`MultipartField` is the SDK's wrapper for the file's content, and `client` is an `AnthropicClient`. The hand-built request code in the quoting system can be replaced by this one call.